Sorting by speed, the developer of a subtitle-translation service on the Claude API finds a clear winner at the top of his results. Its translations scored poorly, and the runner-up costs more per task than his company agreed to pay.

Neither can be chosen, because a measured latency search picks only among eligible entries. An entry is a configuration (one setting of model, effort and thinking) together with the combination of other changes it carries. It is eligible only when it meets all three conditions:

- It clears the quality bar on the eval, judged by the decision rule written down earlier in the search.
- It holds any limit on the second wait, a wait other than the chosen metric.
- It sits within the cost limit per task.

That cost limit is separate from the budget for measuring. He filters the table first and then looks for the fastest.